The `anthropic-version` header is required on requests to the Security posture results endpoint of Claude Platform's Compliance API, and a request that omits it returns 400. The endpoint, `GET /v1/compliance/organizations/{organization_id}/security_posture`, also defines no query parameters at all. Adding any query parameter to the URL leads to a 400 as well. A valid version header in cURL looks like this:

```bash
-H "anthropic-version: 2026-10-21"
```